**Walkthrough: one long research conversation, turn by turn, on the Claude API**

An assistant helps an analyst survey battery suppliers through the Messages API. Four moments in the conversation use features released in September 2026.

**Turn 1.** The application wants cache diagnostics, so it sends the opt-in object immediately:

```json
"diagnostics": {"previous_message_id": null}
```

It includes `diagnostics` on every later turn too. On September 9, 2026, the API began storing a request's fingerprint only when that object is present. A turn with just the `cache-diagnosis-2026-04-07` header would be accepted, yet pointing `previous_message_id` at it would report `previous_message_not_found`.

**Turn 12.** The analyst asks for data held behind an MCP server. The application adds a mid-conversation system message with a `tool_addition` block holding `tool: {"type": "tool_definition", "definition": {...}}`. This option arrived in beta on September 22, 2026, with the `inline-tools-2026-09-15` header. Because the definition is an MCP toolset, the request also needs the MCP connector's `mcp-client-2026-09-15` beta header.

**Turn 13.** The previous response contained an `mcp_tool_listing` block, a record of the tool list fetched from the server. The application sends it back, which pins that list.

**Turn 40.** The first supplier region is finished, and the application chooses this point to compact. It sends the older messages with the top-level `compaction` parameter and the `compact-2026-09-04` header, a beta introduced on September 14, 2026. The request runs in the background and returns a signed `compaction` block that summarizes those messages. Subsequent requests start with the block in their place, followed by the last few turns verbatim. On models with preserved thinking, the thinking in those retained turns can remain valid.